**Q: My provisioning script creates Claude workspaces and retries on any 503. Today it hit `workspace_created_incomplete`. Retrying the create is fine for that one, isn't it?**

It is not. With `workspace_created_incomplete` (HTTP status 503), the Claude Workspaces API is telling you that the Workspace was created. What went wrong is that some of what the request asked for did not take effect, or may not have. The create request should not be sent again.

Have your script treat this code as an exception to its retry rule. The details object, `WorkspaceCreatedIncompleteErrorDetails`, carries `workspace_id`, the ID of the Workspace that the request created. The error's `message` says what to do with that Workspace, so read it and follow it using that ID.